Zoom Whiteboard for Claude, a plugin in the Claude marketplace that creates and manages Zoom whiteboards from Claude, has five tools for creating whiteboards. One is a general creation tool, one creates a whiteboard by script, and three are named for particular purposes: brainstorming, meeting summaries and strategy analysis. The five tool names are:

```
create_a_whiteboard
create_a_whiteboard_by_script
create_a_whiteboard_for_brainstorming
create_a_whiteboard_for_meeting_summary
create_a_whiteboard_for_strategy_analysis
```